**The `triple_click` browser action**

`triple_click` performs a triple left-click in the browser toolset of the Claude Messages API. Its input type is `BrowserTripleClickInput`. The click can land at a viewport coordinate, which is a point in viewport pixels, or on an element identified by reference, such as one returned by a prior `read_page` or `find` result. The typical effect is to select a line or paragraph.